While tidying a dotfiles repository he inherited, a platform engineer named Oskar finds two Claude Code shortcuts that seem dead. His `~/.claude/keybindings.json` maps one key to `confirm:previousField` and another to `permission:toggleDebug`. Pressing either does nothing, yet the file appears to work otherwise. He suspects a typo or a key conflict.

Neither is the cause. Claude Code doesn't respond to these two actions at all, whatever key is assigned, and both are unbound by default. Naming them is harmless: a `keybindings.json` that includes `confirm:previousField` or `permission:toggleDebug` remains valid. Oskar therefore has no error to repair. He can leave the lines in place, or delete them so that teammates don't expect the keys to do something. Claude Code picks up changes to the file automatically, without a restart.